**Claude Haiku 5.5 is thinking more than I need. Can I turn that off?**

Yes, within limits. Claude Haiku 5.5 thinks by default, and those tokens count against `max_tokens`, so leave room for them. One way to cut thinking is to lower effort, the `output_config.effort` setting that controls token spending. The other is to send `thinking: {"type": "disabled"}`, which is accepted at `high` effort or below. In Python:

```python
import anthropic

client = anthropic.Anthropic()

response = client.messages.create(
    model="claude-haiku-5-5",
    max_tokens=4096,
    thinking={"type": "disabled"},
    messages=[{"role": "user", "content": "Is this review positive? 'Great battery life.'"}],
    output_config={"effort": "medium"},
)
```

Disabling thinking at `xhigh` or `max` produces a 400 error. At those two levels, leave out `thinking` or send `thinking: {"type": "adaptive"}`.